**The four `session.thread_*` events on the primary thread**

`session.thread_created`, `session.thread_status_running`, `session.thread_status_idle` and `session.thread_status_terminated` report the lifecycle of session threads in Claude Managed Agents (beta). They appear on the primary thread, which is the session-level stream at `/v1/sessions/{session_id}/events/stream`. The created event announces a new thread and carries `session_thread_id` and `agent_name`. The running event says a thread began activity. The idle event says the thread's agent awaits input and gives the cause in `stop_reason`. The terminated event says the thread accepts no further input.